The owner of a small bike shop pays his staff through a payroll service that is not linked to Claude. Every pay period he types the numbers into that service by hand, hopping around his notes to find whichever figure the next field wants.

For this situation, the payroll-prep skill in Anthropic's Small Business plugin produces a manual-entry sheet. It applies when no payroll connector is present, meaning no link between Claude and the payroll provider. The sheet holds the same payroll data as the skill's run sheet, laid out in the order the owner's provider asks for it. The skill gives the reason as making the keying-in "transcription rather than translation." The shop owner reads down the sheet and copies each value into the provider's matching field in sequence, without rearranging anything first.